A newly hired estimator asks what exactly he signs off before hours get calculated, especially when a customer orders a part by number alone and sends no drawing.

In the `rfq-to-quote` skill of the Claude for Manufacturing plugin, that sign-off is Gate 3 at step 8. For a modelled line he confirms the model, the tolerance reading, the datum assumptions (every `inferred` datum, by name), the operation list and the open questions the model raised. Every line stops here, repeat parts included. A line with no model, because it is a repeat part, has a current routing or had no Fusion available, is shown the operation list it would be priced from and the tolerance reading. For a part named by number only, Claude is also told to show the revision its routing is for and to state that no drawing was read.